Knowing what needs attention next is the goal of one feature described in Asana's Claude Marketplace listing. To serve that goal, the feature brings priorities to the surface from across a user's meetings, emails, tasks, and conversations. In Asana, an agentic work management platform for people and AI agents, this feature is named Asana Dash.